An engineer building a dashboard for a property firm wants to display only the summary text, and she has been deleting introductory lines with ad hoc string rules.

The Claude Cookbook shows a tidier pattern for the Claude API in Python. The prompt includes "Do not preamble. Wrap your entire summary in <summary></summary> tags." The request then sets the closing tag as a stop sequence, a string that ends the reply:

```python
response = client.messages.create(
    model=model,
    max_tokens=max_tokens,
    system="You are a legal analyst specializing in real estate law, known for highly accurate and detailed summaries of sublease agreements.",
    messages=[{"role": "user", "content": prompt}],
    stop_sequences=["</summary>"],
)
return get_text(response).split("<summary>", 1)[-1].strip()
```

Here `model` defaults to `claude-sonnet-5-5`, `max_tokens` to 8192, and `get_text` is the notebook's helper for the reply text. The stop sequence trims the closing tag, and the split drops everything up to and including the opening tag.